PHP SDK 1.0.0 marks the line for Anthropic's Claude Managed Agents examples in PHP: they need that version or a later one. The reason lies in the `::with()` static methods that build typed parameter objects. Before 1.0.0, most of those calls require a `type:` argument, which the examples leave out. A call such as this one is written for 1.0.0 and up:

```php
use Anthropic\Beta\Agents\BetaManagedAgentsAutoPolicy;

$policy = BetaManagedAgentsAutoPolicy::with();
```